A support engineer wants an alert only when a session crashes, not each time one finishes. Her current workaround scans logs for suspicious words.

On a Claude Code self-hosted environment runner (public beta, Team and Enterprise plans), the `post-session` lifecycle hook runs after the Claude Code child process exits and can read `CLAUDE_RUNNER_EXIT_REASON`, which takes one of four values:

- `completed`: a clean end. The process exited normally, or exited by itself after the session was archived or deleted.
- `failed`: the process crashed, or setup failed after it started.
- `interrupted`: the session was stopped or taken off this runner.
- `abandoned`: reserved for a session another runner claimed. The hook doesn't currently fire in that case.

She tests for `failed` and calls her own alerting command, written here as `your-alert-command`:

```bash
if [ "$CLAUDE_RUNNER_EXIT_REASON" = "failed" ]; then
  your-alert-command "$CLAUDE_RUNNER_SESSION_ID"
fi
```